**List Session Threads (Claude API, beta sessions API)**

List Session Threads is an endpoint in the Claude API's beta sessions API. It uses the GET method and lists the threads that belong to one session:

```http
GET /v1/sessions/{session_id}/threads
```

The path has a single placeholder, `{session_id}`, which names the session. No thread ID appears in it, because the endpoint addresses the session's whole collection of threads. The other thread endpoints, such as Get Session Thread, extend this path with a `{thread_id}` segment.